Removing a public method or keyword from the `anthropic` Ruby gem takes two stages: deprecation through a forwarding alias plus `warn(…, category: :deprecated)`, and removal later, in step with the other SDKs. Such removals have to be caught in review, because CI's check misses both removals and renames. That check puts back `client_test.rb` and the generated tests from the release base and lints them with `./scripts/lint`, but lint never type-checks `test/`. In anthropic-sdk-ruby it is called `./scripts/detect-breaking-changes`.